**I basically live in Telegram. Can I message Claude from there on my phone while Claude Code does the work on my laptop?**

Yes, that is what Claude Code Channels are for. With Channels, you ask Claude something from your phone through Telegram, Discord, or iMessage, and the work runs on your own machine.

Channels are separate from the Claude mobile app's options. In the Claude app for iOS and Android, Remote Control connects you to a Claude Code session on your computer, while cloud sessions run on cloud infrastructure. Pick Channels when you want to ask from one of those three messaging apps and keep the work on your machine.